**Handover note for whoever inherits the nightly triage job**

You now own a scheduled deployment in Claude Managed Agents (beta, `managed-agents-2026-04-01`). It starts a triage agent each night, and that agent delegates to a labelling subagent. These are the behaviors that caught me out.

**Editing the agent is not enough.** The deployment holds on to the agent version it already has. After I improved the agent, the nightly sessions kept using the old version until I updated the deployment, passing the same agent ID in `agent`. That update is what moves it to the latest version.

**Archiving the subagent breaks the next night.** The first trigger afterwards records a failed run with `agent_archived_error` and pauses the deployment. Recover in this order:

1. Update the agent so that the subagent is removed or replaced.
2. Update the deployment with the same agent ID in `agent`.
3. Unpause the deployment.

**For a break, use pause.** With the Python SDK:

```python
client.beta.deployments.pause(deployment_id)
# later
client.beta.deployments.unpause(deployment_id)
```

Do not reach for `archive`, which is permanent and leaves the deployment unmodifiable. Pausing in the middle of the night also won't halt a triage session that has already begun, because only future scheduled triggers are suppressed.

**Paused nights are gone.** Unpausing clears `paused_reason` and resumes at the next scheduled occurrence. If the job was paused for four nights, those four triggers are not made up afterwards.